Lena, a data engineer, asked Claude Code to restructure an import script and found that the whole approach was wrong. She started reverting files by hand, one after another.

Claude Code can undo the change in one step. Lena types this command, or presses Esc twice while the prompt is empty:

```
/rewind
```

She picks the prompt that produced the unwanted change and chooses **Restore code and conversation**.

One limit matters in her case. During the task, Claude ran a shell command to install a package. Files changed only by shell commands are not rolled back, so whatever that install altered stays as it is, and Lena has to handle it separately. A file that Claude edited with its file editing tools is different: rolling back also undoes shell-command changes made to it after that edit.